Before giving an adapted agent more tools, a developer should review what that agent ingests. The same guidance asks that the existing read-only and shell rules stay in place and that connectors exposing read-only tools be preferred. Anthropic sets out these three recommendations in the security considerations of the Claude for Financial Advisors README, addressed to anyone who adapts the plugin's agents.